**Q: So I've generated a little context blurb for every chunk for my embeddings. When I add a reranker, does it get the blurb too, or only the raw chunk?**

In the Claude Cookbook guide "Enhancing RAG with contextual retrieval" (September 13, 2024), it gets both. The reranking model, Cohere's `rerank-english-v3.0`, receives the original chunk content together with the generated contextual description, so it has rich information for precise relevance judgments. The Python example joins the two fields for each candidate in `semantic_results`, the output of the embedding search:

```python
documents = [
    f"{res['metadata']['original_content']}\n\nContext: {res['metadata']['contextualized_content']}"
    for res in semantic_results
]
```

The original text comes first, followed by a blank line and the description labeled `Context:`. That `documents` list is what the reranker scores.